`api_actor` and `admin_api_key_actor` are two key-based `actor.type` values in the Claude Compliance API Activity Feed. An `api_actor` marks a request to the Claude API or the Compliance API made with a customer-issued key, and has `api_key_id`, `ip_address` and `user_agent`. Compliance API calls produce it for both Compliance Access Keys and Admin API keys. An `admin_api_key_actor` marks an organization admin using an Admin API key to manage users, invites, workspaces or API keys, and has `admin_api_key_id`, `ip_address` and `user_agent`.